Priya runs IT for a design agency. On Monday several colleagues mention that chatting with Claude and working in Cowork now seem to be one combined experience, and she wants to know when that was switched on and by whom.

The Claude Compliance API has the record. Its endpoint `GET /v1/compliance/activities` lists activities for her tenant, and the type `org_chat_cowork_unified_enabled` (object `OrgChatCoworkUnifiedEnabled`) means that the organization's setting for the unified Chat and Cowork experience was turned on.

```http
GET /v1/compliance/activities?activity_types[]=org_chat_cowork_unified_enabled
```

Each match has an `actor` and may include `created_at`. The fields `current_value` and `previous_value` are optional and hold a boolean or null, so her script has to handle absent values. Turning the setting off is a separate type, `org_chat_cowork_unified_disabled`.